An operations engineer wraps a Ruby chatbot in a shell script and needs two guarantees: the link to the tool server gets closed however the program ends, and a crash shows up as a failing exit code. The Ruby client in the Model Context Protocol (MCP) tutorial "Build an MCP client" (docs version 2026-07-28) gives both. Its `cleanup` method closes the transport, the stdio connection to the MCP server, with `@transport&.close`; the safe-navigation operator skips the call if no transport was created. The main block calls `cleanup` from its `ensure` clause, while the top-level `rescue` prints the error message and exits with status 1.

```ruby
def cleanup
  @transport&.close
end
```

```ruby
begin
  client.connect_to_server(ARGV[0])
  # API key check goes here
  client.chat_loop
rescue => e
  puts "Error: #{e.message}"
  exit 1
ensure
  client.cleanup
end
```